Data stories are a feature that Claude Data, the product previously called Claude Dashboards, added when it became generally available. Claude can help a user draft a data story or a narrated video from that user's metrics. What Claude produces is a draft, and Anthropic's changelog presents it as something for the user to review before sharing it with anyone else.